# Design note: one Claude Code permission warning, a short form and a full form

Claude Code warns about a `Bash` allow rule whose `*` comes before the subcommand, such as `Bash(git -C * status *)`. The warning is advisory. It exists so that you can narrow a wildcard that reaches further than you meant, and Claude Code neither drops the rule nor alters how it matches. How you see the warning, and how you find the rule, depends on the way the session runs.

**Interactive sessions get a row.** A single line appears below the startup banner, and the full warning is written to the debug log:

```text
⚠ Allow rule Bash(git -C * status *) allows any option at its * · use an exact value
```

The row repeats the rule but omits its location. To learn where the rule is defined, run `/permissions` and select it.

**Non-interactive mode with text output gets the full text on stderr.** This form carries the location in parentheses:

```text
Permission allow rule (.claude/settings.json): Bash(git -C * status *) has a wildcard before the rest of the command, so it also matches any options inserted at that position and approves them without a prompt. For git, options such as -c and --exec-path can run arbitrary commands. Replace that * with the exact value you mean, or only use * after the subcommand (for example Bash(git status *)).
```

The parentheses can hold a settings file path or the `--allowed-tools` flag itself. A `claude-settings-<hash>.json` path that is absent from disk represents an inline `--settings` value, and the repair belongs in the JSON given to that flag.